To stop local Claude Code sessions from clobbering each other's unrelated data in a mod, store each item under a separate key instead of packing several items into one value. With everything in a single key, a session saving one item would replace what another session had just saved for a different item. Separate keys avoid that, because `$.store.set` modifies only the key it names in the mod's shared `$.store`. The protection covers different keys only, and a value that several sessions write under one key remains exposed to lost writes.